Seeing first-hand what configuration changes in Claude Code was the point of a stock-versus-tuned exercise planned for Anthropic's developer conference in San Francisco on May 7, 2026. The same task was to be run under both conditions, with the tuned side using project context files, custom commands, hooks and subagents, set up the way Anthropic does it internally. Attendees would judge the difference themselves. The exercise belonged to the Code w/ Claude 2026 San Francisco workshop called "How we Claude Code".